A research associate's instruction file for Claude keeps growing with every edge case she records, and it has just passed 450 lines. She wonders when it becomes too long and what to do with the overflow.

Her file is a SKILL.md, the required main file of a Claude skill. The skill-creator skill, found in the financial-analysis plugin of Anthropic's financial-services GitHub repository, advises keeping the SKILL.md body to the essentials and under 500 lines to minimize context bloat. When a file approaches that limit, its content should be split into separate files.

Splitting comes with a condition the guide calls very important: each new file must be referenced from SKILL.md, with a clear description of when to read it. That way the reader of the skill knows the file exists and when to use it. She moves the detail out and adds a line in SKILL.md for each new file.